**Q: To keep things tidy, could several small customers share one EFS user profile that we update as the group changes?**

No, on both counts. An Enterprise Frontier Safeguards (EFS) eligibility mark covers one customer only, so a user profile isn't shared with or reused for another. Create a single profile per customer. The exception runs the other way: a customer who serves Claude to their own customers gets two user profiles.

Frequent updates are out as well. A customer's user profile shouldn't change, and when a change is necessary, make it no more than once in any 30-day period. Save each user profile ID with the matching customer record so you can find it again.